Dan, a hobbyist programmer, spotted what looks like a bug while experimenting with the Model Context Protocol (MCP). He has kept it in a private notes file for weeks, believing he needs an invitation or some membership before speaking up.

The governance model in SEP-932, a Specification Enhancement Proposal created on 2025-07-08, set no such barrier. It defined a Contributor as any individual who files issues, submits pull requests or participates in discussions. No formal membership or approval was required for the role.

Under that definition, Dan becomes a Contributor simply by filing his issue, and sending a pull request or joining a discussion would count equally. Contributor was the first of four levels, followed by Maintainers, Core Maintainers and Lead Maintainers. SEP-932 has Final status and records the design as accepted, without later changes.